The `meeting-sdk/linux` skill is part of the partner-built Zoom plugin in Anthropic's knowledge-work-plugins GitHub repository, and it guides the building of headless C++ meeting bots. One of its warnings concerns raw data, meaning the audio and video of a meeting. The skill states that the Zoom Meeting SDK for Linux, unlike the Zoom Video SDK, demands explicit permission for that data. A bot has to call `StartRawRecording()` first, and only afterwards can it subscribe to audio or video.

```cpp
// MUST call StartRawRecording() first
auto* record_ctrl = meeting_service->GetMeetingRecordingController();
```